Typed text becomes an executed command whenever the focused window is a terminal, a run dialog or a launcher. A `type` call that looks like ordinary text entry is therefore a consequential action on a desktop driven through the Anthropic TypeScript SDK's beta computer toolset, particularly since screen content can try to direct typing into the wrong window. Key presses can also arrive in the `text` of a click, scroll or drag. The gate for all of these is the `confirm` option on your `BetaAbstractComputerToolset20260801` subclass, which runs a call only on `true`.